**Q: Setting calendar reminders for credential renewals. When will my Compliance Access Key run out, and what error will I see when it does?**

There is no date to put on the calendar for that key: Compliance Access Keys are not created with an expiration date.

The key type to track is the Console Admin API key (`sk-ant-admin01-...`). Once its expiration date has passed, the Compliance API rejects it with a 401 of type `authentication_error` and this message:

```text
API key has expired.
```

The fix is to create a new key and point your integration at it. A Compliance Access Key can still return a 401 for other reasons, such as an invalid value or the key having been disabled or deleted.